*Right now my script downloads the whole run history of a Claude Managed Agents deployment and throws away the successes client-side. I figured the API had no filter. True?*

A filter exists. ListDeploymentRuns returns the `deployment_run` records, one per trigger attempt, for the scheduled deployment that you name in `deployment_id`. Add `has_error=true` to narrow the list to failures:

```
GET /v1/deployment_runs?deployment_id=...&has_error=true
```

Without that parameter you get the deployment's runs unfiltered. The list is paginated, so keep your paging logic. Each failed run carries an `error.type` in place of a `session_id`. The SDK method is `client.beta.deployment_runs.list` in Python and `client.beta.deploymentRuns.list` in TypeScript, and both add the beta header `anthropic-beta: managed-agents-2026-04-01` automatically.